**Q: I'm an admin on a Team plan. If I upload a custom skill in Claude.ai, will everyone in my organization get it?**

Not according to Anthropic's November 19, 2025 guide to creating Skills. It states that skills uploaded in Claude.ai (the Claude apps) are individual to each user. They are not shared organization-wide and cannot be centrally managed by admins.

A custom skill, meaning instructions you write in a SKILL.md file to extend Claude for a specific task or domain, is added in Claude.ai by going to Settings. Two conditions apply: custom skills require a Pro, Max, Ultra, Team or Enterprise plan, and code execution must be enabled.